**The Linked platforms page**

Linked platforms is a Claude Console page (`https://platform.claude.com/keys/linked-platforms`) that belongs to the customer's organization in Linked billing, the beta feature through which an OAuth app bills Claude API requests to that customer. Members of the organization with the Admin or Billing role can open it. It displays the app's spend this month against the cap, the customer's limit on spend through the app, within about a minute. It also displays the app's cost and usage this month, refreshed every few hours.